The `Other` row of a question Claude asks follows vim rules when vim mode is on in Claude Code. Each time the row is focused it starts in INSERT mode, except in screen reader mode. Escape there doesn't cancel the question right away. The press switches the row to NORMAL mode or drops a half-typed vim command. To cancel the question, press Escape again in NORMAL mode.